Contract review in Legora, a legal work platform powered by Claude, does two things according to Legora's Claude Marketplace listing. It identifies deviations from standard terms, meaning places where a contract departs from them, and it gives the user a prioritized list of issues to address. The listing presents contract review as one of four capabilities, alongside legal research, due diligence, and drafting.